`google-ads-audit` is one of the instruction-only skills in Google Ads Optimizer, the Claude marketplace plugin made by Automations.app. The skill covers two situations: running a Google Ads audit, and triaging a performance drop that affects the whole account. It also prioritizes the fixes across campaigns.